**Q: Which files should I read before editing the road trip planner?**

For the road trip planner quickstart in `anthropics/claude-quickstarts`, a Next.js chat on a Claude Managed Agent session, its CLAUDE.md names three files worth reading before you change anything:

- `src/lib/use-managed-agent-session.ts` is the client runtime. It holds a single EventSource connection, the SDK accumulator, and the habit of re-syncing whenever the stream connects.
- `agents/setup.sh` is where each vault credential's `injection_location`, the spot in the request where the key goes, is set.
- `agents/roadtrip-planner.md` contains the planner's prompt and its `multiagent` roster. The roster names the reviewer agent by path, as `agents/plan-reviewer.md`.

Together they cover the streaming client, the credential setup and the agent definition.